**Comparison: test verification before and after the issue #22 fix**

In Anthropic's archived riv2025-long-horizon-coding-agent-demo project, the file `src/security.py` decides whether the coding agent may mark a test as passing. The project's CLAUDE.md records how that rule and its surroundings changed in commits on `kb/improved-harness`.

| Aspect | At issue #17 | After the fix |
|---|---|---|
| Accepted evidence | A Playwright screenshot plus a console file, hardcoded for every test | Also a `-result.txt` file containing `VERIFIED_BY: backend-verify.cjs`, with no screenshot required |
| Route for backend tests | None | `frontend-scaffold-template/backend-verify.cjs`, which runs shell commands and writes `-result.txt` and `-console.txt` |

Under the earlier rule, the gap showed in the test suite rather than in the application. The agent had built shared, infra, backend and frontend correctly, but its 220 tests were frontend-only, with zero for shared code, infrastructure or backend. CLAUDE.md blamed the screenshot gate and judged the agent's choice rational, since only tests that yielded a screenshot could be counted as passing.

The new script and the sentinel check came with three supporting changes:

- **Commands.** DynamoDB scan/query, CloudWatch logs and Lambda invoke, all AWS data-plane commands, joined the agent's security allowlist.
- **Permissions.** The CDK stack added `AgentCoreBackendTestPolicy`, whose IAM permissions are limited to canopy-* resources.
- **Instructions.** The prompts gained backend-verify.cjs examples for all categories, and the initial and continuation messages in `claude_code.py` gained category-specific verification guidance.

Anyone adapting the code is advised by the README to review the IAM policies, the command allowlist and the test-verification gates against their own threat model, because the repository receives no further security patches.